An IT administrator at a research institute is setting up a laptop for a physician who will draft trial plans with Claude. He needs to know what must be installed so the tool can look up existing studies.

The clinical-trial-protocol-skill from Anthropic's anthropics/healthcare repository lists the clinical trials MCP server as a required prerequisite. This server supplies the tools the skill uses for trial lookup, `search_clinical_trials` and `get_trial_details`. There are two ways to install it. The administrator can drag and drop its `.mcpb` file into Claude Desktop, or he can configure it manually in Claude Desktop settings.

Verification is built into the workflow: Step 1 of the skill, Research Similar Protocols, automatically tests MCP connectivity at startup.